**Does the Compliance API expose MIP labels anywhere, or only file events?**

It does expose them. The Activity Feed, which you query with `GET /v1/compliance/activities`, shows Microsoft Purview sensitivity labels, also called MIP labels, for files uploaded by your members. Both upload destinations are covered: a file added to a chat and a file added to a project.

Reading the feed takes a Compliance Access Key or an Admin API key with the `read:compliance_activities` scope. Don't expect the file's name next to the label, though: as of September 24, 2026, `filename` on file activities is always `null`, an empty string, or omitted.